**Post-incident review: the Claude Tag Bundle instructions that survived a reset**

This illustrative review covers an internal admin tool built on the Claude Tag API, a beta for Claude Enterprise organizations.

**What was expected.** A "Reset" button was supposed to remove the instructions from a Claude Tag Bundle by calling Update Bundle.

**What happened.** After the button was pressed, the old text was still stored on the Bundle.

**Cause.** The tool set `instructions` to a null value. The API does clear instructions when it receives `null`, but the tool's client was one of those that leave null fields out of the request. The body arrived with no `instructions` field, and Update Bundle reads a missing field as "change nothing."

**First attempted fix, which failed.** An engineer sent a single space, remembering that this works for a Slack channel. It does: text with no visible character clears a channel's or workspace's instructions. For a Bundle, the same value is refused with `400`.

**Fix that worked.** The tool now sends an empty string:

```json
{"instructions": ""}
```

**A false alarm during verification.** A tester reported that a session opened before the fix still had the old guidance. That is by design, because a running session keeps whatever instructions it started with.

**Follow-up changes.**

1. The tool distinguishes three intents: replace (send text, which is stored untrimmed), clear (send `""`), and keep (omit the field).
2. The team's Go service sets the field under its Go name, `Instructions`, which C# also uses.
3. The edit box displays a UTF-8 byte count against the 10,000-byte maximum, since a character count can look fine for text that will be answered with `400`.